Every request from a veterinary clinic's front-desk bot carries an identical list of tools for appointments and vaccination records. The developer wants the Claude API to reuse that list and assumes that each tool needs its own flag.

One flag is enough. Prompt caching in the Claude API stores a prefix of the request up to a marker called a breakpoint. Putting `cache_control` on the last tool in the `tools` array caches all tool definitions, from the first tool through the marked one. The field sits next to `name`, `description` and `input_schema`:

```json
{
  "tools": [
    {
      "name": "find_slot",
      "description": "Find an open appointment slot",
      "input_schema": {
        "type": "object",
        "properties": { "date": { "type": "string" } },
        "required": ["date"]
      }
    },
    {
      "name": "get_vaccinations",
      "description": "List a pet's vaccinations",
      "input_schema": {
        "type": "object",
        "properties": { "pet_id": { "type": "string" } },
        "required": ["pet_id"]
      },
      "cache_control": { "type": "ephemeral" }
    }
  ]
}
```

Here both `find_slot` and `get_vaccinations` are cached.